Mei trains new account managers, and she is writing a cheat sheet for a plugin that the team has added to Claude. She wants to sort its tools into two piles: those about what the account agents remember and those about what the agents have decided.

With the Actively plugin for Claude, which gives access to Actively AI's per-account agents, the tool names make the split visible. Four tools work with agent memory:

```
get_agent_memory
get_agent_memory_sections
get_bulk_agent_memory
search_agent_memory
```

Three tools are for agent decisions:

```
get_agent_decisions
get_agent_decisions_sections
get_bulk_agent_decisions
```

The groups mirror each other, since each has a plain `get_agent_` tool, a `_sections` tool and a `get_bulk_` tool. Memory has one more, `search_agent_memory`, and Actively's list contains no matching search tool for decisions. Together the two groups make up seven of the plugin's 13 tools.